Deciding which customers to review first is a question that a finance or credit team can ask Claude, with the ordering based on recent alerts, exposure and risk changes. The same team can check portfolio health by asking which customers show elevated risk or signs of deterioration. These two uses appear in the Claude marketplace listing for D&B Finance Analytics, a product that requires its own license.